Latency ratings for Claude models compare each model with the rest of the current lineup. Claude Haiku 5.5 is rated Fastest, Claude Sonnet 5.6 is rated Fast, and Claude Opus 5.6 and Claude Fable 5.2 are each rated Moderate. A rating is not a fixed response time: the latency of a real request depends on thinking effort, on the length of the prompt, and on the length of the output.